A developer converts a tool catalog to on-demand loading, sends the first Claude API request, and gets a 400 saying that all tools cannot be deferred. The cause is that the deferral setting went onto every entry in `tools`, even the tool search tool that Claude uses to find the others. The corrected declaration for the regex variant is `{"type": "tool_search_tool_regex_20251119", "name": "tool_search_tool_regex"}`. The other tools can stay deferred. What changed is that the search tool no longer carries `defer_loading: true`.